A newly created Developer API key is visible in full exactly once in the Claude Console. Since this key is the secret that lets code call the Claude API, copy it while it is on screen and keep it in a safe location; a secrets manager is one example. The Console won't show the complete value again, so the remedy for a lost key is to create a new one.